Now and then, a fantasy sports assistant's log records "no guidance received" for a consultation that worked. The code closes its record as soon as the consulting thread ends, and anything arriving afterward is dropped.

The assistant uses an advisor in Claude Managed Agents (beta), a model that the session's primary thread consults mid-turn through a thread named `anthropic.advisor`. The typical event order is:

1. `session.thread_created`
2. `session.thread_status_running`
3. `agent.thread_message_received`, which carries the advice
4. `session.thread_status_idle` with `stop_reason: end_turn`
5. `session.thread_status_terminated`

This order is typical, not promised. The advice delivery is not guaranteed to precede the advisor thread's idle or terminated events, so those events do not prove that the advice was already delivered. The record should be marked as delivered when `agent.thread_message_received` arrives with `from_agent_name` set to `anthropic.advisor`, and the code should keep listening after the idle and terminated events.